A hydrologist named Anders analyzes river-flow data. His day is split among a notebook for exploring the numbers, a terminal for setting up the packages each project needs, and an AI assistant in a separate window for writing scripts. He would like fewer windows and one place to do all three.

The Claude marketplace listing for Kilo by Anaconda, an AI coding agent powered by Claude, describes that combination under the heading "Code, analyze, and build with AI". It says users can write code with an agent, run notebooks and manage conda environments in one app. It also states that users have access to 19,000 vetted packages. By that description, Anders could have the agent write a script, run his analysis in a notebook, and manage the project's conda environment without leaving the app.